# Scenario: three ways to ask a Claude stock agent a second question

A Python agent on the Claude API (model `claude-opus-5-6`, adaptive thinking, one `get_record` lookup tool) has just answered whether product MUG-7 will sell out before a reorder lands. Its `messages` list holds that question, Claude's thinking, and the records for MUG-7 and supplier SUP-2. The user now types, "How about MUG-9? Can both share one order?"

**Option 1: start a new list.** The new request would carry neither the first question nor the SUP-2 result, so nothing from the earlier work would be available to reuse.

**Option 2: rewrite the old list.** Condensing the first turn or adjusting its wording conflicts with preserved thinking, which links each thinking block to everything ahead of it. Earlier messages should stay untouched.

**Option 3: append.**

```python
messages.append({"role": "user", "content": question})
```

This is the right choice. The same tool loop runs again with the same request settings, and the prior thinking and tool results are sent along automatically because they're in the list.

**Outcome.** In Anthropic's illustrative transcript of this agent, `claude-opus-5-6` fetches only MUG-9 and doesn't request the supplier again. The new record shows about 10 weeks of stock from SUP-2, and the stored supplier record supplies the 200-unit minimum order. Claude concludes that one order can cover both products.

Option 3 is one of three habits that a tool loop with thinking requires. The history only gains entries, each response is stored and sent back in full, and content blocks are read according to their type.